**Finding background sessions once the computer is back on**

Restarting or shutting down a computer stops any Claude Code background sessions that were running on it, even though these sessions normally carry on with no terminal attached. To check what became of them after the machine starts up, open a shell and bring up agent view, the research-preview screen that shows the state of each background session. The command that opens it is `claude agents`.